A junior developer in her first month asks a mentor which jobs to give an AI tool and which to do herself.

Anthropic's 2026 Agentic Coding Trends Report describes how engineers developed intuitions on this over time. Historically, they tended to delegate tasks that were easily verifiable, where they "can relatively easily sniff-check on correctness," or that were low-stakes, like a quick script to track down a bug. The more conceptually difficult or design-dependent a task was, the more likely engineers were to keep it or to work through it collaboratively with AI instead of handing it off entirely. The mentor can pass on one caution from the report along with the pattern: it says these habits are shifting quickly as models improve.